**Using WebFetch where traffic to Anthropic is blocked**

Before Claude Code's WebFetch tool retrieves a page, a domain safety check normally sends the hostname to `api.anthropic.com`. Deployments on Amazon Bedrock, Google Cloud's Agent Platform or Microsoft Foundry with restrictive egress may block that traffic. For such environments, the check can be skipped by putting `{"skipWebFetchPreflight": true}` in a user, project, local or managed settings file. The trade-off is that the blocklist is no longer consulted and every URL gets attempted, so limiting the reachable domains falls to `WebFetch` permission rules.